In one afternoon, an employment lawyer at a retail chain gets three requests: a manager wants to dismiss someone, recruiting has an offer letter with a non-compete, and a department wants to bring on a designer as a contractor. Each involves a different state.

Anthropic's Claude for Legal has three jurisdiction-aware review agents in its `employment-legal` plugin:

```
/employment-legal:termination-review
/employment-legal:hiring-review
/employment-legal:worker-classification
```

The first command runs Termination Reviewer, which checks a proposed termination against jurisdiction-specific risk flags. The second runs Hire Reviewer, which reviews offer letters and restrictive covenants with a jurisdiction check. The third runs Worker Classification Screener, which tests a proposed engagement against the controlling state test. A risk flag is an aid to the lawyer's own analysis, and the outputs are drafts rather than legal conclusions.